**Are checkpoint files that I supply to `axt-verify` myself, through `--from` or `--from-trusted`, accepted without checks?**

No, they are checked as well. A checkpoint is a signed statement from the Access Transparency transparency log (in beta), and its first line is the origin that identifies your organization's log.

A file passed with `--from` must have a signature that verifies under the ECDSA key built into your `axt-verify` release. That matters for an archive signed before a key rotation, since the signature is tested against the key in the release you are running. The origin rule covers both flags: a `--from` or `--from-trusted` file whose origin is not yours fails. Either failure ends with exit status `1`.